To look at the trace of a Claude Managed Agents session, combine the workspace and the session ID into a link on `platform.claude.com`. Keys belonging to the Default workspace use the word `default` in the workspace position, and other keys use their workspace ID. The pattern for the Default workspace is `https://platform.claude.com/workspaces/default/agents/sessions/{session.id}`, and Python can assemble it from the session object that `client.beta.sessions.create` returns.

```python
workspace = "default"  # use the workspace ID if the key is not in the Default workspace
trace_url = f"https://platform.claude.com/workspaces/{workspace}/agents/sessions/{session.id}"
```